**A worker that refuses to start in a self-hosted sandbox image**

When the worker in a Claude Managed Agents self-hosted sandbox on Kubernetes refuses to start, one known cause is the release of the CLI built into its image. Images built with an `ANT_VERSION` that is too old behave this way. The cutoff is 1.32.0: the worker in this Kubernetes recipe runs only with the `ant` CLI at version 1.32.0 or later, so an image on an earlier release has to be rebuilt with a newer `ANT_VERSION`.